**Event streams in MCP Inspector tabs**

A tab of the MCP Inspector web client keeps exactly one event stream open to the Inspector's backend, the small Node server that owns the actual MCP connections. The backend holds each connection open as a session, and every session that the tab opens is routed onto that single stream. The design follows from a browser limit: only six HTTP/1.1 connections are allowed per host, and all tabs of the same origin draw from those six.